**Q: I wrote a skill with `disable-model-invocation` because I want to run it myself. If Claude tries to call it and gets refused, what's it told to do? I don't want it just imitating the steps by hand.**

Claude Code addressed that concern in version 2.1.222, released August 4, 2026. When Claude tries to invoke a skill marked `disable-model-invocation`, the attempt is refused, and that release improved the wording of the refusal. Claude is now told to ask you to run the skill instead of replicating the skill's workflow on its own. So the refusal gives Claude a specific next step, which is handing the action back to you, the user.